**policy-diff does not draft policy updates**

The policy-diff skill (`/regulatory-legal:policy-diff`) in Anthropic's claude-for-legal regulatory-legal plugin takes a changed regulation, matches its requirements to indexed company policies and identifies what needs updating. Writing the revised policy text is outside its job. The skill lists drafting among the things it does not do and assigns that work to policy-drafting or to a human. Its per-requirement output still names a specific change needed, such as "add a paragraph on X" rather than "update the policy", but it stops short of composing the update.